**Claude Code mods and read-only tool calls (changelog entry)**

A Claude Code mod, whose hooks run on events such as `tool.check`, can now see when a tool reports its call as read-only. The change was announced in the claude.com changelog under the Plugins feature, in an entry titled "A mod can now let read-only tool calls through and ask a person about the rest." With this information, a mod's hook can allow the calls reported as read-only and put the remaining calls to a person as a question.